**Keeping a gateway reachable through a brief database outage**

Letting requests through when Postgres is down does nothing for developers if no requests reach the gateway. A Claude apps gateway fails open by default, meaning inference continues when the spend check can't query the store, but that depends on the load balancer or orchestrator still sending traffic to the replicas. To have replicas continue to pass their readiness check during a short outage of the store, configure `store.readiness_grace_seconds`.